After a fashion retailer added a package described as "helps with anything about products" to its Claude-based merchandising tool, the older size-chart and care-label packages stopped being picked. Neither had been edited.

These packages are Agent Skills, and the newcomer fails the coexistence check, the evaluation dimension that asks whether adding a Skill degrades other Skills. A description that is too broad steals triggers, meaning queries that should have activated existing Skills. Coexistence conflicts have two fixes. The developer can narrow the descriptions, so that the new Skill claims only, for example, writing product page copy. Or, if the three Skills overlap in substance, they can be consolidated into one, as long as evaluations confirm that it performs equivalently. Evaluating each new Skill alongside the existing set is how such conflicts are caught before production.